**Proving recovery before it is needed**

When a control band is breached, the closing the loop play in Stage 6 (Maintain) of the AI-native SDLC playbook triggers a return to the previous version. That moment is too late to discover the procedure doesn't work. So the undo path is reduced to one command that Claude Code can execute and is practiced often in staging, making rollback the best-rehearsed route through the pipeline.